A mobile developer has defined a code-review agent in Claude Code. He wants it to keep what it learns about the app rather than begin from nothing each time.

Claude Code 2.1.33 added support for a `memory` frontmatter field for agents, which enables persistent memory. Frontmatter is the header block at the top of the agent's definition. The field works with one of three scopes: `user`, `project` or `local`.

Since the knowledge he cares about concerns this one app, he picks the `project` scope and adds this line to the agent's frontmatter:

```yaml
memory: project
```

Had he wanted a different scope, he would write `user` or `local` in place of `project`.